**Messages failing through our gateway with server-side Auto mode checks on. Quickest fix?**

Turn off two settings in Claude Desktop on third-party (3P), `inferenceGatewayAutoModeServerChecks` and **Allow Auto mode**, and then have users restart. Switch off both of them, not only the first, which is deprecated in favor of **Allow Auto mode**.

This has a cost: while `inferenceGatewayAutoModeServerChecks` is off, Manual shell commands in the Claude tab get no check. Before turning the settings back on, confirm that the LLM gateway forwards the `anthropic-beta` value and the `safeguards` session details, and returns `safeguard_results` and tool-use IDs, all unchanged, since the checks require that.